**Claude Tag's offers to help**

An offer to help is one of the things Claude Tag may do in a channel under the default **Respond automatically** option. When a thread leaves a concrete next step that Claude could take for someone, Claude may offer in that thread to take it. The offer comes in one of two forms: a one-line reply that everyone can see, or a private suggestion, which is a card visible only to that person.